**My worry with Claude Code's Concise output style is that it'll shorten a failing test log or a security warning and I'll miss something. Does it squeeze everything?**

It doesn't. Concise normally leads with the result and skips preamble, narration and recaps, but two categories stay at full length. The first is anything you need in order to act safely: error reports, failing test output, security warnings, and confirmations for destructive actions all retain their complete content. The second is anything you request. Ask Claude Code for an explanation or for more detail while Concise is active, and Claude answers in full.